**Timestamps match but `state` says `review_due`. Wait for a feed event?**

*The Security posture endpoint's `attested_at` equals my newest `renewed` activity's `created_at`. I figured I'd hold off until the Compliance API Activity Feed tells me something changed.*

Don't wait for one. If the newest stored activity is `attested`, `changed`, or `renewed`, its time matches `attested_at`, and `state` is `review_due`, `check_passing`, or `setting_changed`, the daily check's verdict is Expected. It also means the attestation is not in effect.

Act one time on each new state as the endpoint shows it. Should the state return to `in_force`, that resets the tracking, so a later move to one of those three states calls for action again.